**Q: I was looking at my MCP server's logs, and it seems like everyone on claude.ai shows up from just a few networks. Am I reading that right?**

You are. Traffic from claude.ai to an MCP server is proxied through Anthropic's egress, so every web user arrives from the same small set of IP ranges. The abuse-protection reference in the `build-mcp-app` skill of Anthropic's `mcp-server-dev` plugin lists them in CIDR notation (a base address plus a prefix length):

```
160.79.104.0/21
153.61.216.0/21
2607:6bc0::/48
```

The reference points to https://platform.claude.com/docs/en/api/ip-addresses for these addresses. Because the ranges are shared, an IP address does not identify an individual claude.ai user, and a server can rate-limit only the aggregate Anthropic pool.